**Q: Which accounting, payroll, payment and storefront tools does Anthropic's small-business plugin list as connectors?**

The plugin's `shared/connector-neutrality.md` groups them into four categories, and the connectors inside each category are treated as peers:

| Category | Connectors |
|---|---|
| Accounting ledger | MYOB, NetSuite, QuickBooks, Xero, Zoho Books |
| Payroll | Gusto, QuickBooks Payroll |
| Payments | PayPal, Square, Stripe |
| Storefront and point of sale (holds orders and stock) | Shopify, Square |

Square appears twice, under payments and under storefront and point of sale. The names are in alphabetical order, which is the order every list in the plugin uses when it names more than one connector.